Connecting an agent to Airwallex's capabilities is the job of a public command-line interface (CLI), according to an entry in the Claude plugin marketplace. That entry also says that its plugin packages finance Skills, already built, together with Model Context Protocol (MCP) servers. The plugin that bundles these Skills and servers, and whose listing names the CLI, is Airwallex AgentOS.